The `usage` object in a response from the Claude API's OpenAI SDK compatibility layer, which lets an official OpenAI SDK call Claude models, reports token counts. Three of its fields are fully supported: `usage.completion_tokens`, `usage.prompt_tokens` and `usage.total_tokens`. Its two detail fields, `usage.completion_tokens_details` and `usage.prompt_tokens_details`, are always empty, so code should not expect a finer breakdown from them.